It's Saturday, and a piano-tuning service's appointment assistant won't start new chats because its model was retired overnight. The person who maintains the assistant's definition is away until Monday, but the on-call developer can edit the code that opens each chat.

That code offers a way through. Claude Managed Agents (beta) lets a request override the model when it creates a session. An override that names a supported model replaces the agent's retired model for that session, so customers can book again.

The override has limits. It applies only to the session being created, so the agent still needs a proper update on Monday. Sessions that already exist can't change their model. Naming the retired model doesn't work anywhere: a request that sets it in a session override or on an agent returns a 400 error. The override should carry the new model's settings along with the model.